Always-on compaction of a session's history is how Managed Agents handles long conversations on the Claude API, but that route is not listed on every platform. For either Microsoft Foundry hosting option, Anthropic or Azure, and for Claude Models on Google Cloud (Google managed), availability covers just one API. Developers on those platforms get automatic summarization at a token count by opting in to the threshold compaction beta through the Messages API.